A playground, as Anthropic's Playground plugin for Claude Code defines it, is a self-contained HTML file made of three parts. Interactive controls sit on one side of the page. A live preview occupies the other side. At the bottom is a prompt output, which comes with a copy button for taking the generated text out of the page.